**How to prepare a Python notebook for the Claude Cookbook RAG guide**

These steps set up the environment for Anthropic's Claude Cookbook guide "Retrieval augmented generation" (July 2, 2024). Retrieval Augmented Generation (RAG) lets Claude answer from your own documents, and the guide implements it in Python.

**Step 1: Get two API keys.** You need one key from Anthropic and a second from Voyage AI. An Anthropic key alone is not enough, because the basic RAG system pairs an in-memory vector database with embeddings that come from Voyage AI.

**Step 2: Install the dependencies.** Run the setup cell:

```python
## setup
%pip install anthropic
%pip install voyageai
%pip install pandas
%pip install numpy
%pip install matplotlib
%pip install seaborn
%pip install -U scikit-learn
```

There are seven install commands. Only the last one, for `scikit-learn`, carries the `-U` flag. If a package is already present, pip prints lines that begin with "Requirement already satisfied".

**Step 3: Know what each library does.** The `anthropic` package is how the notebook interacts with Claude. The `voyageai` package generates high-quality embeddings. Four more libraries, `pandas`, `numpy`, `matplotlib` and `scikit-learn`, handle data manipulation and visualization. The cell also installs `seaborn`.

The two service libraries line up with the two keys: `anthropic` goes with the Anthropic key, and `voyageai` goes with the Voyage AI key. With both keys and the packages ready, you can start on the basic RAG system.